**Q: I cancelled a long Snowflake query through the SQL API and got 200 back. So it's definitely stopped?**

Not necessarily. The snowflake-api skill's reference in Anthropic's claude-tag-plugins repository describes `POST /api/v2/statements/{handle}/cancel` in the Snowflake SQL API v2 as best-effort. The endpoint answers `200` both when the cancellation took effect and when it did not, so that status code cannot confirm the outcome. To learn what state the statement is in, you can poll it with `GET /api/v2/statements/{handle}`, which returns `202` while the statement is still running. The cancel call accepts one query parameter, `requestId`.